A Microsoft 365 administrator is deploying Claude in Office against his company's own cloud, and two colleagues are waiting on him. One needs the customized file for the add-in, and the other needs a link for granting administrator approval in Azure.

The claude-for-msft-365-install plugin, in Anthropic's anthropics/financial-services repository, has a dedicated command for each, run inside the session:

```
/claude-for-msft-365-install:manifest
/claude-for-msft-365-install:consent
```

The first generates the customized manifest XML for the Claude Office add-in. The second produces the Azure admin consent URL for the add-in's app registration. Both jobs also appear in the plugin's interactive wizard, `/claude-for-msft-365-install:setup`, which handles admin consent and writes the manifest along with provisioning cloud resources. The two separate commands give him each output individually.